An online shopper got the help she needed on step two of a long checkout and would like to finish the rest by herself. The store's developer needs to give customers like her a way to stop the shared view from their own side. The quick start in the Zoom plugin's Form Completion Assistant guide, part of Anthropic's knowledge-work-plugins repository, places an "End Assistance" button inside the help widget that displays the PIN. Its click handler checks that `sessionRef`, the stored Zoom Cobrowse SDK session, exists. It then calls `sessionRef.end()` and hides the widget.

```html
<button id="end-session">End Assistance</button>
```

```javascript
document.getElementById("end-session").addEventListener("click", () => {
  if (sessionRef) {
    sessionRef.end();
    document.getElementById("help-widget").style.display = "none";
  }
});
```

The element with the ID `help-widget` is the one holding the PIN.